When a Claude API request supplies tools, the API inserts a system prompt that enables tool use, and its length varies by model. A size of 354 tokens under `tool_choice` of `auto` or `none`, rising to 474 under `any` or `tool`, identifies Claude Sonnet 5. The smaller pair of 290 tokens (`auto` or `none`) and 410 tokens (`any` or `tool`) identifies Claude Opus 4.8.